**Finding where a Slack channel's guest policy is set**

To learn which settings level supplies the `guest_policy` of a Claude Tag Slack channel, a Terraform configuration looks at an object with six read-only members. In alphabetical order they are `default`, `slack_channel`, `slack_default`, `slack_grid_channel`, `slack_parent_channel` and `slack_workspace`. Each channel returned by the Anthropic Terraform provider's `anthropic_beta_claude_tag_slack_channels` data source carries that object under `sources`, the attribute that records the origin of each setting. Its full path is `items.sources.guest_policy`.

```hcl
data "anthropic_beta_claude_tag_slack_channels" "team" {
  slack_workspace_id = "T0123ABCD"
  slack_channel_id   = "C0456EFGH"
  include_inherited  = true
}

output "guest_policy_levels" {
  value = data.anthropic_beta_claude_tag_slack_channels.team.items[*].sources.guest_policy
}
```